**My colleagues use self-hosted Managed Agents. Do I need to ask for access too?**

That depends on organization membership. When you're a member of a Claude Console organization that was already granted access to self-hosted Claude Managed Agents, two actions apply: sign in to the Claude Console, then select that organization as the one you're working in. When none of your organizations has access, the people who handle the request are your Anthropic account team.